Ravi leads a platform team that ships one approved Node tool server to every engineer's machine. He wants that tool to run in Claude Code and has no objection to hosted tools reached over the network, apart from those already blocked.

With **Allow local MCP servers** off in the Enterprise Admin Console, he can name the one local MCP server in the JSON on the **Claude Code** page:

```json
{
  "allowManagedMcpServersOnly": true,
  "allowedMcpServers": [
    { "serverCommand": ["node", "/opt/example/mcp-server.js"] },
    { "serverUrl": "*" }
  ]
}
```

The `serverCommand` entry permits the local server by its exact command and arguments. The `serverUrl` entry of `*` permits every remote server that Ravi hasn't blocked. To confirm the result, an engineer who has that server starts a new session and runs `/mcp`, where the server appears. Claude Code ignores this list if **Allowed plugin MCP servers** is filled in on the **Connectors** page.